A charity's donation-reporting chatbot saves conversations in a table with just two columns, speaker and visible text. That was enough to display chats, but now Claude writes scripts that stop midway to ask for donor totals, and the table can't rebuild the follow-up request.

Programmatic tool calling on the Claude API (code execution tool `code_execution_20260120` or later, on models such as Claude Opus 5.6) resumes paused code when the client sends the full conversation history plus its result. The replayed assistant turn keeps any text and both structured blocks:

```python
{"type": "server_tool_use", "id": "srvtoolu_abc123",
 "name": "code_execution", "input": {"code": "..."}},
{"type": "tool_use", "id": "toolu_def456", "name": "query_database",
 "input": {"sql": "<sql>"},
 "caller": {"type": "code_execution_20260120", "tool_id": "srvtoolu_abc123"}},
```

The first block holds the script that Claude wrote. The second is the pending call, whose `caller.tool_id` points to that script's block. The chatbot should store whole content blocks, along with the `container` ID, which the continuation also requires.